Thirty seconds of silence counts as "probably stuck" in the PHP monitor that a translation agency built for its glossary-maintenance agent. The guess confuses slow work with a real wait for a human decision.

Claude Managed Agents states the answer on the event itself. In the PHP SDK, a tool-use event on the session stream has the property `$event->evaluatedPermission`, and the value `'ask'` means the call is paused until the client decides. Two event types have to be checked: `agent.tool_use` and `agent.mcp_tool_use`, the latter for tools on MCP servers.

```php
// $stream comes from streamStream()
foreach ($stream as $event) {
    if (in_array($event->type, ['agent.tool_use', 'agent.mcp_tool_use'], true) && $event->evaluatedPermission === 'ask') {
        // paused: send a tool confirmation for $event->id
    }
}
```

A monitor that tests only `agent.tool_use` misses paused MCP calls. An `ask` occurs under the `always_ask` permission policy, and under `auto` when it reaches no determination.